**Surely a ticket with no question in it can't be classified? I was going to dump those into a catch-all bucket in my Claude API router (`claude-haiku-5-5`).**

A statement can still carry a request. Customers often express what they need indirectly, and "I've been waiting for my package for over two weeks now" might be a way of asking for order status. The classifier might misread the intent (the category describing what the customer wants) on tickets like this, because the request is never spelled out.

The remedy is to show Claude real customer examples of these indirect requests, each one paired with its underlying intent:

```text
Ticket: I've been waiting for my package for over two weeks now.
<intent>Order Status</intent>
```

Draw the examples from tickets that your customers actually sent.